# Exam Problems with Solutions: What Does a Failing Request Return?

In each problem, a Java application sends thinking blocks back after rewording a tool description. That edit fails the prefix check, the test that models with preserved thinking run to confirm `system`, `tools`, and earlier messages are unchanged since each block was produced.

**Problem 1.** The team wants to know the outcome but hasn't chosen a behavior. What must they look up first, and what is the setting called in their code?

*Solution.* The model that the request is sent to, because it determines the result whenever no behavior is chosen. The API name is `prefix_mismatch_behavior`, enabled by the beta header `thinking-binding-controls-2026-08-01`. Java and PHP spell it `prefixMismatchBehavior`; C# and Go spell it `PrefixMismatchBehavior`.

**Problem 2.** The model is Claude Sonnet 5.5 on Claude Models on Google Cloud (Google managed), with the setting unset. The project's first use of any Claude model there was on August 31, 2026.

*Solution.* A 400 error. For Sonnet 5.5, Claude Fable 5.1, Opus 5.5, and Haiku 5.5, the error applies to projects that first used Claude there on or after that date, and the date itself is included.

**Problem 3.** As in Problem 2, but the project first used a different Claude model there in July 2026.

*Solution.* Not determined. First use of any Claude model sets the date, and an earlier project can receive the 400 error or no error.

**Problem 4.** The request targets Claude Opus 5.6 as an item in the Message Batches API, with the setting unset.

*Solution.* No error, even though an ordinary request to Opus 5.6 would be rejected with a 400. The API can drop the item's failing thinking blocks.